**`/status` in Claude Code says it "runs commands only from the organization whose commands ran here first". Meaning?**

That text means the computer doesn't accept your organization's commands. As a result, Claude Code in the terminal applies neither `hooks` nor `statusLine` from the JSON on the **Claude Code** page of your Enterprise Admin Console. The exact wording in `/status` is that Claude Code `runs commands only from the organization whose commands ran here first`.

It happens when the computer's managed settings don't name your organization in `forceLoginOrgUUID`, or the computer has none, and another organization's commands ran in that user account in the last 30 days. If your JSON sets `hooks`, Claude Code also stops using your connection at the next start.